The `input_transformations` array appears beside `usage` in a Claude Messages response when the model supports thinking and the request sent the beta header `anthropic-beta: thinking-binding-controls-2026-08-01`. Each entry gives a thinking block's `path`, plus a `type` and a `reason` that say what happened to it:

```json
{
  "input_transformations": [
    {
      "type": "thinking_dropped",
      "path": "messages.1.content.0",
      "reason": "prefix_binding_mismatch"
    }
  ]
}
```

Claude API token counting has no such array. Even with that header, a count names neither the dropped blocks nor the reasons for dropping them.